**When we move from Amazon Bedrock to Amazon Bedrock (bedrock-runtime), does the set of Claude models with classifier refusals just get bigger?**

It grows, but it also loses one model. A classifier refusal is a Messages API response with `stop_reason` set to `refusal`, returned when a safety check declines the request, and each Bedrock platform lists its own models for it.

Four models appear only for Amazon Bedrock (bedrock-runtime): Claude Fable 5.2, Claude Mythos 5.2, Claude Opus 5.6 and Claude Sonnet 5.6. One appears only for Amazon Bedrock: Claude Mythos 5.

Seven are common to both: Claude Fable 5.1, Claude Mythos 5.1, Claude Fable 5, Claude Opus 5.5, Claude Opus 5, Claude Sonnet 5.5 and Claude Haiku 5.5. That makes eight models on Amazon Bedrock and eleven on Amazon Bedrock (bedrock-runtime).